A travel-booking company is writing a runbook for bringing its itinerary agent back after a rollback. Its Kubernetes servers grow and shrink automatically, and they are stopped during the procedure. The author needs the exact restart sequence, including what to do on a failure.

For self-hosted Claude Managed Agents, autoscaled servers stopped for an upgrade, rollback, or restore stay at zero replicas under the usual `helm upgrade` command. The runbook needs two steps.

First, run the server's `helm upgrade` command with these options added:

```bash
--set server.autoscaling.enabled=false --set server.replicas=2
```

If that run fails, keep both options when retrying.

Second, wait until the servers are ready, then run the same command without those options. That re-enables autoscaling. The number of servers briefly drops to one at this point, which the runbook can note as expected.